**How is Claude for Teachers categorized in Anthropic's changelog? Product, feature, account type?**

Anthropic's changelog entry, titled "Claude for Teachers is free for verified US K-12 educators," carries three labels. The product is Claude, the feature is Plugins, and the account type is Individual. If you are scanning the changelog for this announcement, those are the values to look for. The entry itself describes a free offer for verified K-12 educators in the US that includes premium Claude capabilities, teaching skills, and curricula mapped to standards in all 50 states.